**Our Claude Tag channel numbers on the usage page don't seem to cover everything. People without Claude accounts have been DMing Claude in Slack. Where does that spend show up?**

It doesn't appear in the per-channel breakdown. That breakdown, on the usage page at `claude.ai/admin-settings/usage/claude-tag`, lists channels only, so one-to-one DMs from Slack members who haven't connected a Claude account are left out of it. The usage is still counted: when those DMs bill to your organization, they count toward your organization's spend limit, the cap on how much of your usage balance Claude Tag can draw each billing period. Adding up the channel rows therefore won't include this DM usage.